**Who controls what: the three MCP server primitives**

The Model Context Protocol (MCP) gives a server three primitives, the basic kinds of capability it can offer, and what separates them is who is in control. The `resources-and-prompts.md` reference, which ships with the `build-mcp-server` skill in the `mcp-server-dev` plugin of the anthropics/claude-plugins-official repository, sets out the division.

*Tools* are model-controlled. Claude decides when to call them.

*Resources* are application-controlled. A resource is a piece of data identified by a URI, such as `config://app/settings`. Where a tool is called, a resource is read. The host application browses the resources that a server makes available and chooses which of them to load into context.

*Prompts* are user-controlled. A prompt is a message template with parameters, and the host presents it as a slash command or a menu item. The user selects it and supplies the arguments, and the messages that result are placed in the conversation.

Control therefore falls to a different party for each primitive: the model for tools, the host for resources and the user for prompts.

The reference does not treat the three as equally necessary. In its words, "Most servers only need tools." Its advice is to turn to resources or prompts when the shape of the integration doesn't fit "Claude calls a function." A server that offers data for the host to browse, or a message template for a person to pick from a menu, is an example of such a shape.